**`/claude-api preserved-thinking-migration` in Claude Code**

This Claude Code prompt checks your request-building code for preserved thinking, the Claude Platform feature that determines which earlier thinking blocks models such as Claude Opus 5.6 can use. Run `claude update` first, then enter the prompt in the repository that builds your requests:

```text
/claude-api preserved-thinking-migration
```

The places that need fixing are those where your code changes `system`, `tools`, or an earlier message between requests. Such changes make thinking blocks fail the prefix check, which covers what came before each block.